Moving a workout in TrainingPeaks or scheduling one in intervals.icu is something a user can ask Claude to do. Other available actions are putting training on Google Calendar, logging meals, and using Hevy to create strength routines or log workouts. The plugin that gives Claude these abilities, as its Claude marketplace listing states, is athletedata.